Verification Portal entry works in one of three ways. The usual one is signing in at https://portal.anthropic.com. People who sign in to the Claude Console through AWS or Google Cloud use a different door: they click **Open Verification Portal** on the Console's Grants or Programs page. A company without any Anthropic organization creates a free account in the portal and selects **Company or organization**. The portal is where cloud accounts are linked to Anthropic organizations.